"Retrieval Augmented Generation with Contextual Embeddings" is a guide in Anthropic's claude-cookbooks GitHub repository, kept in the directory `capabilities/contextual-embeddings`. It teaches how to improve the performance of retrieval-augmented generation (RAG) by using contextual embeddings. The technique adds relevant context to each chunk, meaning each of the smaller pieces a document is split into for retrieval, and it does so before that chunk is embedded.